Converted tools still need something to execute them. After a client-side MCP helper in the Anthropic SDK turns Model Context Protocol (MCP) tools into Claude API tools, the next call in Python looks like this:

```python
runner = client.beta.messages.tool_runner(
    model="claude-opus-5-6",
    max_tokens=1024,
    messages=[{"role": "user", "content": "What tools do you have available?"}],
    tools=[async_mcp_tool(tool, mcp_client) for tool in tools_result.tools],
)
```

Go calls `client.Beta.Messages.NewToolRunner()`, C# `client.Beta.Messages.ToolRunner()`, PHP `$client->beta->messages->toolRunner()`, Java `client.beta().messages().toolRunner()`, and TypeScript `client.beta.messages.toolRunner()`. In every case the destination is the SDK's tool runner.